Sandboxes that stay gone even after an agent is resumed are one consequence to weigh before enabling **Auto-pause** in self-hosted Claude Managed Agents. The sandboxes of all the agent's sessions end, every running session of that agent stops, and no new session can start while it is paused. Those are the effects of a pause by risk detection, which checks recent sessions for risks.